**Code review: treating token IDs as a measure of meaning**

A learner studying how language models such as Claude represent text submitted this Python helper. A token is a chunk of text with a numerical ID, and the function is meant to flag tokens that mean similar things.

```python
def are_related(id_a, id_b):
    return abs(id_a - id_b) <= 1

are_related(9906, 9907)  # True
```

**Blocking issue: the premise is wrong.** IDs 9906 and 9907 are neighbors in the vocabulary list and nothing more. Numeric closeness says nothing about meaning, so the `True` above is misleading. The function also fails in the other direction: "cat" and "kitten" are close in meaning even if their IDs are far apart.

**What to compare instead.** Models capture similarity through embeddings. An embedding gives each token a score along many dimensions, which turns the token into a point in space, and similar tokens land nearby. A toy version with two labeled axes looks like this:

```
"cat" = [ 8.0,  3.5 ]    cute, big
```

Adding a third axis for "dangerous" could help separate a tiger from a kitten.

**Caution for the rewrite.** Do not assume that a real embedding has a position to read off as "cuteness." The dimensions in a large language model carry no labels. The model invents or discovers them during training, and a single dimension may capture something for which people have no good word. Cuteness is represented somewhere in the numbers, but working out what the dimensions mean is one focus of interpretability research.